# Worked example: from two 10-K PDFs to a first answer

This Python example comes from the Claude Cookbook recipe "SubQuestionQueryEngine" (published March 1, 2024). It assumes LlamaIndex's `Settings` already holds Claude Opus 5.5 (`claude-opus-5-5`) as the LLM and an embedding model. The data is a pair of 2021 10-K SEC filings, one from Uber and one from Lyft.

If the code runs in Jupyter, and only then, start with these lines. Jupyter keeps its own event loop running, and async queries would nest a second loop inside it, which is normally not allowed.

```python
import nest_asyncio
nest_asyncio.apply()
```

Next, read each PDF with its own `SimpleDirectoryReader` call.

```python
from llama_index.core import SimpleDirectoryReader

lyft_docs = SimpleDirectoryReader(input_files=["lyft_2021.pdf"]).load_data()
uber_docs = SimpleDirectoryReader(input_files=["uber_2021.pdf"]).load_data()
```

In the recipe's run, `len(lyft_docs)` was 238 pages and `len(uber_docs)` was 307. Each filing then gets its own `VectorStoreIndex`. The `[:100]` slice keeps only the first 100 pages of each. Calling `as_query_engine` turns an index into an object that accepts questions.

```python
from llama_index.core import VectorStoreIndex

lyft_index = VectorStoreIndex.from_documents(lyft_docs[:100])
uber_index = VectorStoreIndex.from_documents(uber_docs[:100])

lyft_engine = lyft_index.as_query_engine(similarity_top_k=5)
uber_engine = uber_index.as_query_engine(similarity_top_k=5)
```

Finally, ask one engine a question with the asynchronous `aquery` method and take the text from `response.response`.

```python
response = await lyft_engine.aquery(
    "What is the revenue of Lyft in 2021? Answer in millions with page reference"
)
print(response.response)
```

The same `await ... aquery(...)` pattern applies unchanged when the recipe later queries a `SubQuestionQueryEngine`, the engine that splits one question across both filings.